**Whether a Claude Desktop SSH host receives the user's Kerberos ticket**

The user's Kerberos ticket doesn't reach the host over the connection that carries a Claude Desktop SSH remote session, whether the OpenSSH client or the built-in client connects. A jump host named with `ProxyJump` needs its own review, because a different `ssh` process reaches it and follows that jump host's entry. The setting kept off on the session connection is `GSSAPIDelegateCredentials`, and writing `GSSAPIDelegateCredentials yes` in the host's entry doesn't turn it on there.